**Charting a team's coding-assistant activity in Prometheus**

Dana leads a platform team and has been asking engineers to report by hand how often they use Claude Code. Her company already runs Prometheus, and she would rather see the numbers there.

Claude Code can export usage data through OpenTelemetry (OTel), configured with environment variables. `CLAUDE_CODE_ENABLE_TELEMETRY=1` is required, because it turns on telemetry collection. Two more variables choose where each signal goes:

- `OTEL_METRICS_EXPORTER` accepts `console`, `otlp`, `prometheus` or `none`.
- `OTEL_LOGS_EXPORTER`, which covers logs and events, accepts `console`, `otlp` or `none`. Prometheus is not an option for logs.

Both variables take comma-separated exporter types, and `none` disables that signal. Dana wants metrics only, sent to Prometheus and to the console exporter while she tests:

```bash
export CLAUDE_CODE_ENABLE_TELEMETRY=1
export OTEL_METRICS_EXPORTER=prometheus,console
export OTEL_LOGS_EXPORTER=none
claude
```

She confirms the setup by looking for `claude_code.session.count`, which Claude Code emits when a session starts.